**Scripts that match dialog text in Claude Code**

A script that searches Claude Code's dialogs for hint text may need an update if it was written before December 9, 2026. The text that it should now expect is in lower case, for example `enter to confirm`. The cause is a change to the key hints in dialogs, which shipped in Claude Code 2.1.341.